**Troubleshooting: code breaks after the Anthropic Python SDK moves to 1.x**

**Symptom.** An application built on a 0.x release of the Anthropic Python SDK, the Python client for the Claude API, stops working after the dependency is raised to 1.x. The team followed an upgrade checklist that a colleague wrote.

**Possible cause A: an unhandled breaking change.** The 0.x to 1.x upgrade is a major-version change, and it breaks some existing code. Open `MIGRATION.md` at `https://github.com/anthropics/anthropic-sdk-python/blob/main/MIGRATION.md`. It pairs old code with its replacement for the breaking changes. Look for the entry whose "before" code resembles the failing line, and apply the "after" code.

**Possible cause B: Python is too old.** Version 1.x has a new minimum Python version. Read the figure in `MIGRATION.md` and compare it with the interpreter in the failing environment. The same file gives the upgrade command, so confirm that the team ran that one.

**Possible cause C: the checklist was wrong.** Put the colleague's checklist next to `MIGRATION.md` and compare them. The guide kept in the SDK repository is the authoritative record of a major-version package upgrade, and it takes precedence wherever the two differ.

**Possible cause D: the fix was borrowed from another language.** Someone may have patched the failure by adapting a TypeScript or Go sample. Replace that code using Python material. The `anthropics/anthropic-sdk-python` repository, like every Anthropic SDK repository, has runnable programs in `examples/`, and those give the exact Python syntax that a translation can miss.